Claude 3.5 Sonnet and the Artifacts feature share a launch date: both became available on June 20, 2024. The evaluation set of the Claude Cookbook guide "Retrieval augmented generation", published July 2, 2024, records this date as the reference answer for one of its questions. That guide also used Claude 3.5 Sonnet as the judge model in its recorded run.